`error.details.error_code` tells a client of a self-hosted Claude Managed Agents server that an agent is paused: its value is `agent_paused`, inside a `400` error. Three kinds of request receive this error during a pause, namely new sessions, messages and tool confirmations. Tool results are treated differently and continue to be accepted, unless the same request also carries an interrupt.